Sofia's startup is about to sell a code-review assistant to paying customers. It began as an internal experiment on the Claude Agent SDK, Anthropic's toolkit for building AI agents with Claude Code's capabilities, and she wants to know which rules apply now that outsiders will use it.

Use of the Claude Agent SDK is governed by Anthropic's Commercial Terms of Service, found at https://www.anthropic.com/legal/commercial-terms. Those terms also govern the SDK when it powers products and services that Sofia makes available to her own customers and end users. There is one exception: the terms do not govern to the extent that a specific component or dependency is covered by a different license, as indicated in that component's LICENSE file. Sofia therefore reads the Commercial Terms of Service and checks the LICENSE files of the components and dependencies.